`resp.StopReason != anthropic.StopReasonToolUse` is the test that stands between a Claude response and your tool code in a manual loop built with the Go SDK. When it is true the loop breaks, because any stop reason other than `tool_use` can leave a tool call cut off. Anthropic's sample handles `pause_turn` earlier by re-sending the request, so only two stop reasons keep the loop alive: `pause_turn`, which resumes, and `tool_use`, which executes tools.

```go
// pause_turn was already handled above with continue
if resp.StopReason != anthropic.StopReasonToolUse {
    break
}
// safe to run tool calls from here on
```